**`default_headers` and the Skills beta**

`default_headers` on the `Anthropic` client is the wrong place for the Skills beta, warns the CLAUDE.md of the Skills cookbook in anthropics/claude-cookbooks. A header set there affects all requests, and code execution then becomes required on every one of them. Passing `betas` per request avoids this.

```python
# ❌ Wrong (affects all requests)
client = Anthropic(default_headers={"anthropic-beta": "skills-2025-10-02"})

# ✅ Correct (per-request)
response = client.beta.messages.create(
    betas=["code-execution-2025-08-25", "files-api-2025-04-14", "skills-2025-10-02"],
    ...
)
```